Versions 5, 5-1 and 5-2 line up across two model families when it comes to resuming a paused turn. The pairs are `claude-fable-5` and `claude-mythos-5`, then `claude-fable-5-1` and `claude-mythos-5-1`, and finally `claude-fable-5-2` and `claude-mythos-5-2`. All six appear among the models supported by Resumable Messages, a Claude Platform feature that is in beta.